# Worked example: a TypeScript database agent that reports its own failures

An analyst wants daily signup counts from Postgres without writing SQL. With the TypeScript Claude Agent SDK and DBHub, an MCP (Model Context Protocol) server for databases, the agent finds the schema, composes the query and returns the rows.

The script depends on a `dbhub.toml` file beside it. Its `readonly = true` line makes `execute_sql` reject writes.

```toml
[[sources]]
id = "production"
dsn = "${DATABASE_URL}"

[[tools]]
name = "execute_sql"
source = "production"
readonly = true
```

When DBHub loads this file, it reads `DATABASE_URL` from the process environment, so set the variable first, using your own details:

```bash
export DATABASE_URL=postgresql://user:password@localhost:5432/mydb
```

```typescript
import { query } from "@anthropic-ai/claude-agent-sdk";

try {
  for await (const message of query({
    prompt: "How many users signed up last week? Break it down by day.",
    options: {
      mcpServers: {
        postgres: {
          command: "npx",
          args: ["-y", "@bytebase/dbhub", "--config", "dbhub.toml"]
        }
      },
      allowedTools: ["mcp__postgres__execute_sql"]
    }
  })) {
    if (message.type === "system" && message.subtype === "init") {
      const unavailable = message.mcp_servers.filter(
        (s) => s.status === "failed" || s.status === "needs-auth"
      );
      if (unavailable.length > 0) console.warn("Unavailable:", unavailable);
    }
    if (message.type === "result" && message.subtype === "success") {
      console.log(message.result);
    }
    if (message.type === "result" && message.subtype === "error_during_execution") {
      console.error("Execution failed");
    }
  }
} catch (error) {
  console.log(`Session ended with an error: ${error}`);
}
```

Because `postgres` is passed in `options.mcpServers`, Claude Code sends the init message after its first-turn connection wait, and DBHub shows `"connected"` if it came up within that wait. The filter picks out the two statuses that mark a server as unusable, `"failed"` and `"needs-auth"`. It leaves out `"pending"`, which calls for a later status check.

The `catch` block handles two cases. A single-shot `query()` throws after yielding an error result, by which time the `error_during_execution` branch has already run. If the Claude Code process cannot be started or reached, no result message appears at all.